# Controlling which URLs web fetch may fetch in the Claude API (beta)

In the beta Messages API of the Claude API, a request can state where the URLs available to the web fetch tool come from. The object for this is `BetaWebFetchURLSources`, and it decides which sources contribute to the set of URLs that web fetch may fetch.

Every key of the object is a tagged variant. The `user_input` key has two possible values, `all` and `none`. The other two keys are tool filters, which select among tool results, and each offers four variants:

- `all`
- `none`
- `only`, which takes the results of the named tools and no others
- `except`, which takes every result apart from those of the named tools

A filter names its tools in a `tools` list. Each entry in that list is a `BetaWebFetchURLSourceToolReference`, an object with two fields: `type`, set to `"tool_reference"`, and `name`, a string. For a request that declares a tool called `lookup_docs` (an example name), the entry looks like this:

```json
{
  "type": "tool_reference",
  "name": "lookup_docs"
}
```

One rule ties the filter to the rest of the request: the tool that an entry names must be declared in that same request's `tools[]`.

Web fetch also has its own type for result errors, `BetaWebFetchToolResultErrorCode`. It has ten values. Three of them are `invalid_tool_input`, `url_too_long` and `url_not_allowed`.